**The `display` field of `thinking`**

`display` is a field of the `thinking` parameter in a Claude Messages API request, and it determines what text the thinking blocks contain. On Claude Sonnet 5.5 its default is `"omitted"`, under which thinking blocks are returned with empty text. Setting it to `"summarized"` returns a summary of the reasoning, which your code can read or print. In the Anthropic Python SDK the argument to `client.messages.create` is:

```python
thinking={"type": "adaptive", "display": "summarized"}
```